Dana, a security reviewer at a state agency, is drawing a diagram of where AI-generated commands run on developer laptops. She has placed every command inside the virtual machine she read about for Cowork, and she wants to confirm that the software development mode belongs in the same box.

It doesn't. In Claude Desktop on Claude for Government, Code is the mode for software development, and its sessions use Claude Code built into the desktop application. Those sessions run on the user's workstation itself, outside the local virtual machine that handles shell commands in Cowork and file analysis in Chat. When Claude runs a shell command during a Code session, the workstation's own operating system executes it under the user's own account. Dana should draw Code sessions directly on the laptop and review their protections separately from the virtual machine's.